Every time Kwame's VPN drops, the task Claude was running on his team's Linux box dies at once. A colleague working on a different server has no such trouble.

The likely cause is how the host treats logout. In a Claude Desktop SSH remote session, a remote server and the Claude Code engine run on the host. On hosts that end a user's processes at logout, both end with the SSH connection that started them, so a running turn (Claude's work until it finishes responding) can be lost. Linux hosts do this when systemd-logind's `KillUserProcesses` is `yes` for the SSH user.

The fix belongs to the host's administrator. Kwame should ask for his SSH user to be exempted, for example with `KillExcludeUsers`, so that sessions keep running after the connection that started them goes away.